`oid` holds the managed identity's object ID in a Microsoft Entra token. Setting `claims.oid` to that full ID as an exact value scopes an Anthropic Workload Identity Federation rule to one Azure workload. A `subject_prefix` set to the same full object ID is equivalent, and the Claude Console wizard sets both. Never use a wildcard or partial-GUID `subject_prefix`, because it matches more identities than intended. The ID below is abbreviated; enter it in full.

```json
{
  "match": {
    "audience": "<APP_ID>",
    "claims": {
      "oid": "9f8e7d6c-1a2b-3c4d-5e6f-...",
      "tid": "<TENANT_ID>"
    }
  }
}
```